Kenji inherited two agent projects at an education startup. One is written in Python, the other in TypeScript, and they use different frameworks. Neither records what happens during a run, and he does not want to add that recording by hand in both codebases.

Automatic tracing instrumentation is one of the key capabilities of the MLflow Skills plugin for Claude Code. Instrumentation here means adding tracing to the agent's code. The plugin offers it for both Python and TypeScript, across popular frameworks that include LangGraph, LangChain, OpenAI and CrewAI, among others.

To use it, Kenji opens a project in Claude Code and writes "instrument my agent with MLflow tracing". The plugin routes that request to the appropriate skill. He needs MLflow 3.8+ for the plugin to apply.